**Decision Guide: Which Splice MCP Server Tool Fits the Task**

The Splice MCP Server offers tools for music creators who work with Splice's samples. Splice's listing on the Claude marketplace explains two of them in prose, and the choice between those two depends on what the creator needs.

*When a creator is looking for a particular sound,* the matching tool is Describe a Sound. It searches Splice's sample catalog through natural language, which means that the creator describes the sound in words in order to find the right one. Describe a Sound carries a Beta label.

*When a creator wants ideas for something new,* the matching tool is Create. It builds stacks, which are groups of complementary sounds. Splice's listing presents those stacks as something that can inspire a music creator's next project.

*When a creator wants to know which tool names exist,* the listing supplies five identifiers:

- `describe_a_sound`
- `create_stack`
- `prompt_to_stack`
- `share_stack`
- `download_asset`

Three of the five names contain the word "stack": `create_stack`, `prompt_to_stack` and `share_stack`. The other two are `describe_a_sound` and `download_asset`.

*When none of the listed tools covers the need,* the set may be larger later. Splice's listing says that more tools will be added to the Splice MCP Server over time, and that they will bring more of Splice's capabilities to users' workflows. That is a statement about future additions, and the listing gives neither names nor dates for them.